A finance partner asks an engineering director what last month's AI-assisted code port cost, step by step. The sessions are closed, and nobody kept figures as they went.

Anthropic's Claude Code Migration Kit hit that wall in its own testing. Its run notes say that after Run 2, the C → Rust port on 2026-06-11, cost was unreconstructable after the fact. The kit was changed so that every gate, each checkpoint in the migration process, appends to `migration/cost-log.tsv`. The record builds up during the run instead of being pieced together later.

The first live test exposed a second problem. In Run 3, also on 2026-06-11, the cost-log rows came out malformed. The kit's prompts were then changed to show a literal example row.